**The thread stream endpoint with previews enabled**

`GET /v1/sessions/{sid}/threads/{tid}/stream` streams the events of one thread in a Claude Managed Agents (beta) multiagent session. It accepts `event_deltas[]`, the same parameter that the session-level stream takes, and with it the client sees the subagent's text as the model generates it:

```
GET /v1/sessions/{sid}/threads/{tid}/stream?event_deltas%5B%5D=agent.message
```

The brackets are URL-encoded as `%5B%5D`. Previews cover plain assistant text only.